A developer building a classroom math helper in Python has a working addition function. She wants Claude to use it while answering a question, and she wants to print each message of the exchange as the conversation proceeds.

The beta tool runner in the Anthropic Python SDK does this. It runs tools when Claude calls them and handles the request/response cycle. She creates it with `client.beta.messages.tool_runner`, passes the function decorated with `@beta_tool` directly in `tools`, and iterates over the runner to get each message:

```python
from anthropic import Anthropic, beta_tool

client = Anthropic()


@beta_tool
def calculate_sum(a: int, b: int) -> str:
    """Add two numbers together.

    Args:
        a: First number
        b: Second number
    """
    return str(a + b)


runner = client.beta.messages.tool_runner(
    model="claude-opus-5-6",
    max_tokens=1024,
    tools=[calculate_sum],
    messages=[{"role": "user", "content": "What's 15 + 27?"}],
)
for message in runner:
    print(message)
```

Additional decorated functions go into the same `tools` list, as in `tools=[get_weather, calculate_sum]`.